`@anthropic-ai/claude-agent-sdk/core`, the TypeScript Agent SDK entry for applications that bundle the SDK, requires v0.3.282 or later, but some of its exports need newer releases:

- The alpha `prewarm()` function is in `/core` on Agent SDK v0.3.314 or later.
- The `getSessionInfo()` function is in `/core` on Agent SDK v0.3.326 or later.
- The alpha functions for session forks, Remote Control and usage stats are in `/core` on Agent SDK v0.3.354 or later.